# The degradation map and the gaps list

The config profile of Claude for Manufacturing, a plugin in Anthropic's `claude-plugins-official` repository, includes a table called the degradation map. Each row names a configuration item, the skills that read it, and what those skills do when the item is missing. The missing behavior is always "state the limit," never "guess." All twelve of the plugin's skills are built against this table, and the profile captures every value listed in it regardless of which skill reads the value in a given run. Step 11 of the `onboarding` skill generates its gaps list from the map.

Several rows set a fallback, most of them labelled. Without a plant setting, `customer-inquiry-intake` and `rfq-to-quote` treat a request for quote (RFQ) as stale after 5 business days, marked *default, not plant-set*. With no report depth, `ncr-writeup` and `root-cause-capa` write in full detail. Missing templates produce a neutral structure flagged as not the plant's controlled format, and missing vocabulary produces canonical names described as canonical. When no sites are configured, the plant is treated as single-site, and a skill asks before applying any site-scoped value.

Commercial rates have a row of their own. A rate resolves first from an `MFG_*` environment variable, then from a confirmed rate, then from a placeholder, which is an assumed value. With nothing on file, the gaps list names the rate but never a value. `quote-build` blocks the line the rate feeds, `daily-production-report` prices scrap only and states that downtime is unpriced, and `breakdown-diagnosis` reports downtime in hours only.

The setup summary and the config profile page are similarly restrained. They report each rate as confirmed (with who gave it and when), set in environment, or not set. Only a placeholder may show its value there, since it is not the plant's real figure.